While writing a summary for the leadership team, a security analyst at a game studio is about to state that one Claude toggle now stops employees from taking company files out on purpose. A colleague asks her to check that claim first.

The toggle is the Claude Enterprise setting "Restrict verified-domain connectors to your enterprise." It allows only Claude accounts in the Enterprise organization to connect supported services, such as Google Drive or Box, using an email address on the studio's verified domains. It doesn't replace data loss prevention. It is a safeguard against accidentally connecting a work account to the wrong Claude account, for example linking work Gmail while signed in to a personal account. It is not a control against deliberate data movement, and her summary should describe it as protection against mistakes.